`AudioRawData` is the object that the Zoom Video SDK for Windows passes to raw audio callbacks. The Zoom plugin's Raw Audio Capture example reads it with four methods. `GetBuffer()` returns the PCM buffer as a `char*`, `GetBufferLen()` returns the buffer's length, `GetSampleRate()` returns the sample rate, and `GetChannelNum()` returns the number of channels.

```cpp
char* buffer = data->GetBuffer();
unsigned int length = data->GetBufferLen();
unsigned int sampleRate = data->GetSampleRate();
unsigned int channels = data->GetChannelNum();
```